**Equal-value exchange in the tres-asc845-swap-reprice-skill**

The tres-asc845-swap-reprice-skill, part of the TRES Finance plugin for Claude Code, implements equal-value exchange under ASC 845 (Nonmonetary Transactions). A swap has an outflow, the asset surrendered, and an inflow, the asset received. In a simultaneous swap, the skill takes the fair value of the outflow as the best evidence of what the inflow is worth. It therefore changes the inflow legs so that they match the outflow legs.